# Questions and Answers: Research in the competitive-brief Skill

*Where does research fall in the workflow?*
It comes second. The competitive-brief skill, from the product-management plugin in Anthropic's anthropics/knowledge-work-plugins repository, has four steps: scope the analysis, research, generate the brief, and follow up.

*What does the skill tell Claude to look for on the web?*
The list includes what competitors publish themselves: product pages and feature lists, pricing pages and packaging, and recent launches, blog posts and changelogs. It also includes press coverage and analyst reports, customer reviews and ratings, job postings, and social media and community discussions.

*Which review sites are named?*
G2, Capterra and TrustRadius are the three named.

*Why read job postings?*
The skill treats them as a signal of strategic direction.

*Does Claude also search internal material?*
That depends on the tools that are connected. If a knowledge base is connected, the skill directs Claude to search for existing competitive analysis documents, find win/loss reports or sales battle cards, and pull prior competitive research. If a chat tool is connected, it directs Claude to search sales or product channels for competitive mentions and to find recent deal feedback involving competitors.

*What does the brief then say about each competitor?*
Its Competitor Overview gives a company summary (founding, size, target market, and funding or revenue if public), the product positioning, and recent momentum in the form of launches, funding, partnerships and customer wins. Its Positioning Analysis examines how each competitor positions itself through its target customer, category claim, key differentiator and value proposition.